The guarantees of strict tool use (`strict: true` on a Claude API tool) come with one condition: the response's stop reason has to be `tool_use`. With that stop reason, the `input` field of a `tool_use` block strictly follows the `input_schema`, the JSON schema that the tool declared. Other stop reasons carry no such promise. A response that stops with `schema_enforcement_failed`, which is rare, should be discarded, and its calls should not be run.